**Q: I assumed I could call my custom Claude tool "get weather.v2" and that I have to set its type. Is either of those true?**

Neither holds. In the Claude Messages API, a custom `Tool`'s `name` must be 1 to 128 characters matching `^[a-zA-Z0-9_-]{1,128}$`, which excludes spaces and dots. The model calls the tool by that name, and it appears in `tool_use` blocks. The `type` field is optional and may be `"custom"` or null.

The `input_schema` field is a JSON schema with `type: "object"` and optional `properties` and `required`. It defines the shape of the `input` that your tool accepts and that the model will produce.

```json
{
  "name": "get_weather_v2",
  "input_schema": {
    "type": "object",
    "properties": { "city": { "type": "string" } },
    "required": ["city"]
  }
}
```